The `user.custom_tool_result` event, sent with `is_error` set to `true`, ends a custom tool call early in a Claude Managed Agents session with async tools (beta). It suits a call that has reached your time limit or that a user wants canceled. First stop the work in your own code, then send the event. Its text should say that you stopped the call and whether you know the outcome. The field is `isError` in Java and PHP and `IsError` in C# and Go.